A developer at a recruiting platform added a model called `acme-sonnet` to a self-hosted Claude Managed Agents server. Now the sessions that use it can't be given a spending cap.

A session budget depends on prices, and a session can't have one if any of its models lacks a price. An ID that was added or mapped needs its own price when it doesn't begin with a known model's ID, which is the case for `acme-sonnet`.

The fix is an entry under `pricing.models` in the YAML settings file, in US dollars per million tokens, with each price in quotes:

```yaml
pricing:
  models:
    acme-sonnet:
      input: "3"
      output: "15"
```

The developer then restarts the servers and checks that they started.